**Debate students need to show their evidence**

Coaches using a debate-prep app insist that every argument point to an article that students can read. Answers produced from a model's memory alone give them nothing to check.

Retrieval augmented generation (RAG) fits. The app retrieves relevant articles from its library at runtime and passes them to Claude with the student's question. The model can then use information beyond its training data, which reduces reliance on memorization, improves factual accuracy and grounds the response in evidence. RAG can be particularly useful when a task requires explicit citation of sources, up-to-date information or domain-specific knowledge.

One limit applies: RAG's effectiveness depends on the quality and relevance of the knowledge base and of what is retrieved at runtime. The developer needs to curate the article library and test what its search returns.